An administrator who wants to manage service accounts or federation rules by hand needs an OAuth token, since those Anthropic Admin API endpoints reject API keys. The token comes from an interactive `ant` CLI login, done in a profile of its own so that ordinary commands don't inherit admin rights. First run `ant profile list` to see which profile carries the `*` marker, so it can be restored later. The login command that follows is:

```bash
ant auth login --profile admin --scope "org:admin" --base-url https://api.anthropic.com
```